**eSentire ransomware containment rate with Claude, versus industry?**

The figure is 99.96%. Anthropic's customer case study reports that eSentire, a managed detection and response provider whose Atlas platform runs investigations on Claude Opus 4.6, achieved 99.96% ransomware containment before any file encryption. The measure counts attacks stopped before the ransomware could encrypt files. The case study puts the industry average at 44% of ransomware attacks stopped before encryption, so eSentire's reported rate is more than double that average.